Whenever a carrier moves its status page, the tooling at a flower-delivery service deletes Claude's old network rule and creates a fresh one, retyping every setting by hand. A single update call does the job with less to go wrong.

The rule is a domain entry in a Claude Tag Bundle, and the Claude Tag API (beta, for Claude Enterprise organizations only) can change which requests it matches. The request carries just the fields that differ. In Python, with an Enterprise Admin API key that has `write:claude_tag`:

```python
client = anthropic.Anthropic()

domain = client.beta.organization.claude_tag.bundles.domains.update(
    "apr_01Tk7mWb4XcQ9dF2yLs8Vn3e",
    bundle_id="capp_011CZkZjLP1cWxj5EtMmdgbq",
    match={"hosts": ["status.example.com"]},
)
```

Omitted fields, such as the methods and ports here, hold on to their stored values, and the entry keeps its `apr_` ID. The `hosts` list that is sent replaces the stored one. Read-only entries can't be updated through the API.